**Subagent hit `maxTurns` halfway through. Is the work lost?**

It isn't. When a Claude Code subagent stops because it reached its `maxTurns` limit, the cap on its turns, Claude Code marks the output it returns as partial. Claude can then resume that subagent so it continues the job.

You can request this in plain language, for example by telling Claude to resume that subagent and have it finish the task. A resumed subagent keeps its full conversation history, including earlier tool calls, results, and reasoning, so it carries on from what it already did instead of starting as a new instance.